Parallel questions to worker sub-agents are cheap and independent of one another, which is the stated reason for spending most of a round's query budget as long as the headline claim, tagged [GOAL] in the ledger, remains OPEN. Volume alone is not the aim: one attempt reworded several times does not meet the instruction, which asks for genuinely different attempts at the target. The judge receives this guidance in the plan brief of `/math-proof:siege`, from the math-proof plugin in Anthropic's claude-plugins-official repository.